To work out what Claude is told in the events channel, a museum's web developer planned to fetch channel, workspace and organization-wide values separately and merge them in her own code. One flag makes that unnecessary.

The Claude Tag API (beta, Claude Enterprise organizations only) returns the settings that apply in a Slack channel when the read sets `include_inherited` to `true`. In the Python SDK, with an Enterprise Admin API key in `ANTHROPIC_API_KEY`:

```python
import anthropic

client = anthropic.Anthropic()

channel = client.beta.organization.claude_tag.slack_channels.retrieve(
    "slch_011CZkZmRt4vNq8sHbYw2KdX",
    include_inherited=True,
)

print(channel.settings.instructions)
```

The first argument is the channel's `slch_` ID. The flag's spelling depends on the SDK: Java and PHP use `includeInherited`, while C# and Go use `IncludeInherited`. One exception applies: in a channel shared across Enterprise Grid workspaces, Claude might use only the Slack defaults, whatever the API returns.